**Completing a shell command from history in Claude Code**

Retyping a long shell command became avoidable in Claude Code on January 20, 2026. With version 2.1.14, entering a partial command and then pressing the Tab key filled in the rest from bash command history. The feature was called history-based autocomplete, and it worked in bash mode, the mode associated with the `!` character.